**`scan_invalid_archive`**

`scan_invalid_archive` is a `reason` value that the Plugins API returns in a plugin version's `content_scan` object when `status` is `errored`. It means the content scan refused the version's archive or could not process it. As a result, the scan never checked what the files say. Another run of the scan does not help, so fix the archive by changing the files, then store a new version.